**`complianceReview*` permissions and their reach**

Permissions whose names begin with `complianceReview` authorize the Safety Cases API on Claude Models on Google Cloud (Anthropic managed), and they do so for every workspace in the organization.

| Permission | Route |
| --- | --- |
| `complianceReviewCases.get` | `GET /v1/compliance/review/cases/{id}` |
| `complianceReviewCases.list` | `GET /v1/compliance/review/cases` |
| `complianceReviewCases.update` | `POST /v1/compliance/review/cases/{id}/respond` |
| `complianceReviewNotices.list` | `GET /v1/compliance/review/notices` |
| `complianceReviewItems.get` | `GET /v1/compliance/review/items/{id}` |

Just one predefined role contains them, `roles/claude.admin`.